A C# developer's homemade eval loop for a Claude-powered factory shift-handover summariser restarts from zero after every crash and overwrites earlier repeats of the same case. Her machine has neither `node` nor `bun`, so she cannot run the Claude API skill's `runner-scaffold.mjs`.

The skill lets her write the runner in her project's language, provided it keeps these scaffold properties:

- `--variant`, `--model` and `--reps` flags
- rep-aware filenames, such as `traces/<id>_rep<k>.json`, with resume
- backoff
- a per-case wall-clock ceiling
- a failure sidecar
- the harness-integrity gate

Rep-aware filenames with resume address both of her symptoms. The gate is a sha over the runner file plus `_state.json.harness_paths`. The runner refuses to run on a mismatch until she re-approves it, and that approval is hers alone.